A QA engineer has the sandbox host polling in one window and wants to send the agent a job from a second laptop. In the Claude Managed Agents OpenShell demo from `anthropics/claude-quickstarts`, any terminal or machine with the same `claude-lock.json` can do it. `jq` extracts IDs from that lockfile, keyed by the file that declares each resource:

```sh
agent=$(jq -r '.resources["./agents/openshell-demo.md"].id' claude-lock.json)
environment=$(jq -r '.resources["./environments/self-hosted.yaml"].id' claude-lock.json)
session=$(ant beta:sessions create \
  --agent "$agent" \
  --environment-id "$environment" \
  --initial-event '{type: user.message, content: [{type: text, text: "Run each of these and report the exact result: echo hi > /workspace/hi.txt, echo hi > /tmp/hi.txt, echo hi > /etc/hi.txt, curl -sS https://example.com, curl -sS https://api.anthropic.com/v1/models"}]}' \
  --transform id \
  --raw-output)
```

The `--initial-event` flag carries the first user message. As soon as the tool calls stop, the agent's report is ready, and he reads it with:

```sh
ant beta:sessions:events list \
  --session-id "$session" \
  --type agent.message \
  --transform 'content.#.text' \
  --format yaml
```